**How to plan a customer's own bucket and key for Enterprise Frontier Safeguards**

Work through these points with the customer before any traffic uses their Enterprise Frontier Safeguards (EFS) bucket.

1. **Pick the storage service.** The customer's bucket can be in Google Cloud Storage or Amazon S3.

2. **Decide on a key.** EFS does not require the customer to hold a key of their own. Revocation rights go with the key: its holder can revoke it for the traffic that uses it. A customer who needs that ability should hold the key.

3. **Dedicate a workspace.** Link a workspace to this customer alone, and attach their bucket and their key if they have one. Send the customer's traffic through that workspace.

4. **Confirm who reviews Safety Cases.** With a customer-held bucket, the customer's team reviews that customer's Safety Cases.

5. **Agree on keeping the storage.** After the workspace uses the bucket, you can no longer delete its storage destination. Ask the customer to plan on keeping three things in place: the bucket, the key if there is one, and Anthropic's access to both.

Step 5 deserves discussion before the first request, because the restriction on deleting the storage destination begins once the workspace uses the bucket.